**Unverified address on an unverified domain**

When a sign-in names an address that the connector's service has not verified, and the customer's workspace (its tenant in the developer's product) has not verified that address's domain either, the authorization server must refuse it. This rule is stated for Claude-issued identity assertions, the signed JWTs that come from Claude and not from the customer's identity provider. Developers test it before launching Enterprise Managed Auth, which organizations on Claude Team and Enterprise plans use to connect their users to a connector automatically.